Gareth runs a small electronics shop and has soldered together a Bluetooth button for approving Claude's permission prompts. He can't find any way to connect it in Claude for Windows, and he also wonders whether he can count on official support for the feature.

The Hardware Buddy BLE API is only available when the Claude desktop apps are in developer mode. He turns that on through **Help → Troubleshooting → Enable Developer Mode**, which adds a **Developer** menu to the menu bar. From there, **Developer → Open Hardware Buddy…** opens the pairing window, where he clicks **Connect** and picks his device from the scan list.

On support, the protocol reference (REFERENCE.md in anthropics/claude-desktop-buddy) is direct: the API is intended for makers and developers, and it isn't an officially supported product feature. Anyone else who uses Gareth's button would have to enable developer mode too.